**Q: Getting a 400 from `sessions.create()` that lists hostnames as blocked. They're my agent's MCP servers. Is this an auth problem?**

That error points at networking. In Claude Managed Agents, when the environment uses `limited` networking and the agent declares MCP servers, the environment has to permit those servers. If it doesn't, session creation fails with a 400 that names the blocked hosts.

There are two ways to fix it. One is a single setting in the environment's networking config:

```yaml
allow_mcp_servers: true
```

The other is to list the MCP server domains in `allowed_hosts`. With that route, every declared server's domain must be present, so an agent with both GitHub and Slack servers needs both domains. The hosts named in the 400 are the ones still being blocked.